An insurance claims platform already receives Anthropic's flagged-message reports in its cloud storage, and the engineer wants to answer by dropping a file there too. Under Enterprise Frontier Safeguards (beta), those reports are Safety Cases, and a response file written to the bucket that holds them is one way to reply. The location depends on the storage provider.

On Amazon S3:

```
review-responses/<case_id>.json
```

In a Google Cloud Storage bucket that was set up with the Terraform file from the Claude Console:

```
<organization ID>/review-responses/<case_id>.json
```

The Google Cloud Storage path adds the organization ID as a prefix, and both paths name the file after the Safety Case's ID. Placement alone isn't enough. Anthropic has rules for a valid file, and a file that fails them doesn't count as a response, so the engineer should check it against those rules.